**Troubleshooting: skills behave differently in Claude Code after a hooks lock**

These symptoms appear on machines whose managed settings contain:

```json
{
  "strictPluginOnlyCustomization": ["hooks"]
}
```

**A hook no longer fires.** Check where it is defined. The lock stops hooks from user, project, and local `settings.json`. It also stops hooks declared in the frontmatter of personal and project skills, custom commands, and agents, and of those under `--add-dir` directories. Two kinds keep running: hooks in managed settings, and hooks from plugins other than skills-directory plugins.

**The skill is still available, but its hook does nothing.** This is expected. A skill, custom command, or agent whose frontmatter hooks are stopped continues to load while its own surface (`"skills"` or `"agents"`) isn't in the array.

**A skill now prompts for permission.** The `allowed-tools` frontmatter field normally pre-approves the tools it lists. Under the hooks lock, a personal or project skill that declares `hooks` in its frontmatter loses that pre-approval, and users see permission prompts for those tools. There are two exceptions. The skill keeps its pre-approval when it runs in a subagent through `context: fork`, and a skill with no `hooks` declaration keeps it as well.

**A plugin disappeared although only hooks are locked.** See whether the plugin is a folder under `~/.claude/skills/` or `.claude/skills/`. Such folders are skills-directory plugins, and Claude Code stops loading them whenever `strictPluginOnlyCustomization` locks at least one surface, whichever surface that is.

Because the setting is managed-only, a developer can't lift the lock from user, project, or local settings; changes go through whoever deploys the managed settings.